Marcus, an engineering manager at an online education company, is writing a short note for his team about a compliance add-on for Claude. He wants to state accurately what built-in abilities come with it, so that nobody expects more or less than it offers.

The add-on is the Vanta plugin, which connects Claude to Vanta's security and compliance platform. Its listing says that it includes two specialized skills to start, named List Tests and Fix Test. Each skill handles one job. List Tests prioritizes failing compliance tests by framework, cloud provider, or status. Fix Test writes targeted infrastructure-as-code (IaC) remediation against local code and opens a pull request when the user is ready.

Marcus's note can therefore name both skills and pair each with a need: List Tests for deciding what to tackle first, and Fix Test for making the code change.